# Timing reference: how long to wait at each stage of Access Transparency

Access Transparency records views of your data by Anthropic personnel as `anthropic_access` events in the Compliance API Activity Feed. Three separate waiting periods apply, and each starts from a different moment.

| The clock starts when | Wait | What happens |
| --- | --- | --- |
| Access Transparency turns on | Within 2 hours | Recording begins |
| Someone at Anthropic views covered data | Up to 2 business days | The event arrives in the Activity Feed |
| You turn on the **Compliance API** toggle on Claude Platform on AWS | About 1 minute | You can resend the Activity Feed request |

**The 2 business days.** A feed without `anthropic_access` events shows no access by Anthropic personnel for everything Access Transparency covers, but a recent view might still be on its way. The same delay holds on Claude Platform on AWS. There, a list from `GET /v1/compliance/activities` confirms that the Compliance API is on, even when the list has no entries.

**The 1 minute.** This wait follows one specific failure on Claude Platform on AWS: a 400 error reading `Compliance API is not enabled for this organization`. Switch on the toggle on the Compliance page of the Claude Console (platform.claude.com/data-controls/compliance), let about a minute pass, and retry.

**Time spent with the Compliance API off.** This period affects two kinds of records differently. Anthropic goes on recording Access Transparency events, and you can read them after the Compliance API is back on. The organization's other activity goes unrecorded for that period, and no amount of waiting brings it back, because it can't be recovered later.